Halfway through sketching a small chat script for her board-game rules explainer, a developer wonders whether she needs it at all. She only wants to trade messages with a session on her self-hosted Claude Managed Agents server, and to step away without ending it.

The `ant` CLI already offers this. With the CLI pointed at her server and the session's ID in `SESSION_ID`, she runs:

```bash
ant beta:sessions connect "$SESSION_ID"
```

A chat view of the session opens in the terminal, and she types messages there. Ctrl+C leaves the chat, while the session itself keeps running.

The command needs an interactive terminal. Where she has none, she sends a message with `ant beta:sessions:events send` and reads the reply with `ant beta:sessions:events list`.